The `messages create` subcommand of `ant`, the Claude API's command-line tool, calls the Messages API from a terminal and prints the JSON response. It takes the model in `--model`, the token figure in `--max-tokens` and the message in `--message`. Inside the single-quoted message, the keys `role` and `content` and the role value `user` can go without quotes.

```bash
ant messages create \
  --model claude-opus-5-6 \
  --max-tokens 1000 \
  --message '{
    role: user,
    content: "Suggest a name for a chess club."
  }'
```